**Q: I see `read:connectors` for the Connectors API, so I went looking for `write:connectors` on my Enterprise Admin API key. What's the write scope really called?**

Its name is `write:connector_requests`. A key with it can approve or deny connector requests, and it can set and remove blocks.

`read:connectors` covers four things: the connectors in your organization, what each custom role allows on them, the connector requests that members have made, and blocks. A tool that shows members' requests and then lets an admin decide on them would hold `read:connectors` together with `write:connector_requests`, since the write scope doesn't cover read endpoints. The Connectors API is in beta.